The Cost and Usage API and the Analytics API cover the new unified Claude experience on Enterprise plans, and organizations that already use these APIs can keep their existing access keys. Scripts may still need an update. Any script that checks responses against a fixed list of fields or products should have the new ones added, such as the product value `chat_cowork_unified` in the Cost and Usage API and the `chat_cowork_unified_metrics` object in the Analytics API.